**Managing what Claude Tag remembers without asking in the channel**

Talking to Claude in a channel is not the only way to change what Claude Tag has saved to memory. Someone with the Owner role in the Claude organization can read the saved notes, rewrite them, or delete them directly. That access covers both kinds of memory note: the notes kept for an individual channel and the notes kept for the entire workspace. The place to do it is Claude Tag's admin settings on claude.ai.